**A teammate wants to delete our table of Claude message IDs to save storage. Does anything in Enterprise Frontier Safeguards actually need it?**

Keep it. A platform that offers Enterprise Frontier Safeguards (EFS) relies on its own log of message IDs to work out which customer a piece of data belongs to, in two situations. First, when you review a Safety Case, you look up a message's ID in that log to find its customer. That matters because a Safety Case naming one customer's user profile can list other customers' messages too. Second, when an Access Transparency record in your Compliance API Activity Feed has no `user_profile_id`, you match its `resource_details.id`, the message ID, against the same log. A record with neither field names no customer.